**Briefing: reviewing an account and handling claims with the EasyPost plugin**

*What it is.* EasyPost, listed among the plugins in the Claude marketplace under the line "Make smarter shipping decisions, instantly," connects an EasyPost account so that its owner can run shipping tasks from Claude.

*What a user can see.* The listing's claim is that the plugin puts shipping intelligence inside Claude. Package locations, amounts paid, and the account's setup are all said to be visible within the conversation itself.

*Tools for carriers, account details, and paperwork.* Six tools fall in this area. Two refer to carriers, `carrier_metadata` and `list_carrier_accounts`. Two more are list tools, `list_payment_methods` and `list_luma_rulesets`. The remaining pair, `create_report` and `create_scan_form`, are create tools.

*Tools for coverage, claims, and refunds.* Insurance appears in `insure_shipment` and `insurances`. Claims have five tools: `claims`, `create_claim`, `cancel_claim`, `create_claim_message`, and `list_claim_messages`. Refunds have one, `create_refund`.

*Where money moves.* The listing identifies two actions that result in a charge: adding insurance and buying a label. In both cases the payment method on the EasyPost account is billed. The listing states, "Claude shows the carrier, service, and price and asks you to confirm first." A user who requests insurance coverage on a shipment should therefore expect, by the listing's account, to review those details and approve them before the purchase is made.